**Guest accounts and Claude Tag**

A Slack channel that includes guest accounts has Claude Tag turned off by default. In such a channel, even a message that mentions `@Claude` gets no reply. An Owner or a Claude Tag admin can turn Claude on, choosing a single channel, a workspace, or all of Slack as the scope. Members who need it should ask whoever runs their Claude plan about the guest access setting.